**Side by side: one end customer, three request shapes on Amazon Bedrock**

Consider an end customer whose user profile ID is `uprof_011CZkZCu8hGbp5mYRQgUmz9`. The ID attributes Claude requests to that customer, and on Amazon Bedrock it always travels in the request body. The `anthropic-user-profile-id` header isn't read there, so an ID sent only as a header leaves the request unattributed, and you shouldn't expect an error to warn you.

**Python SDK on `bedrock-mantle`.** The latest `AnthropicBedrockMantle` client, for Claude in Amazon Bedrock, sets the top-level `user_profile_id` field from an argument:

```python
from anthropic import AnthropicBedrockMantle

client = AnthropicBedrockMantle(aws_region="us-east-1")

message = client.messages.create(
    model="anthropic.claude-opus-5-5",
    max_tokens=1024,
    messages=[{"role": "user", "content": "Summarize my open orders."}],
    user_profile_id="uprof_011CZkZCu8hGbp5mYRQgUmz9",
)
```

For `bedrock-runtime`, the same SDK package provides `AnthropicBedrock`, whose latest version accepts the ID in the same manner. Its name varies: `BedrockBackend` in Java, `Anthropic::BedrockClient` in Ruby, `AnthropicBedrockClient` in C#, `Bedrock\Client` in PHP, `bedrock::Client` in Rust and `bedrock.WithLoadDefaultConfig()` in Go.

**`InvokeModel`.** The field sits at the top level of the body (other fields omitted):

```json
{
  "user_profile_id": "uprof_011CZkZCu8hGbp5mYRQgUmz9"
}
```

**`Converse`.** The field moves one level down, into `additionalModelRequestFields` (other fields omitted):

```json
{
  "additionalModelRequestFields": {
    "user_profile_id": "uprof_011CZkZCu8hGbp5mYRQgUmz9"
  }
}
```

Code ported between `InvokeModel` and `Converse` has to move the field accordingly.